# Worked Example: Keeping Participant Video Current in the Zoom Video SDK for Web

Suppose a user joins a session in which other people already have their cameras on, and more people come and go later. The Zoom plugin's video-sdk skill, in Anthropic's knowledge-work-plugins repository, handles this with one rendering call, a set of event listeners and a loop.

The rendering call is `await stream.attachVideo(userId, VideoQuality.Video_360P)`, which returns an element for the app to append to the DOM. For the local user, who starts media with `await stream.startVideo()` and `await stream.startAudio()`, the ID is `client.getCurrentUserInfo().userId`.

Later changes arrive as events. The skill marks `peer-video-state-change` as critical: an action of `'Start'` means attach and append the video, and any other action means detach it.

```javascript
client.on('peer-video-state-change', async (payload) => {
  const { action, userId } = payload;
  if (action === 'Start') {
    const element = await stream.attachVideo(userId, VideoQuality.Video_360P);
    document.getElementById(`video-${userId}`).appendChild(element);
  } else {
    await stream.detachVideo(userId);
  }
});
```

Three more listeners complete the set. On `user-added` the app creates a UI container for the newcomer. On `user-removed` it cleans up with `stream.detachVideo(payload[0].userId)`, indexing into the payload because it is an array. On `connection-change` it reads `payload.state`.

People who were present before the join are covered by the loop, which first waits 500 ms so that all participants are loaded, then renders everyone with video on except the current user.

```javascript
await new Promise(resolve => setTimeout(resolve, 500));

const users = client.getAllUser();
const currentUserId = client.getCurrentUserInfo().userId;

for (const user of users) {
  if (user.bVideoOn && user.userId !== currentUserId) {
    const element = await stream.attachVideo(user.userId, VideoQuality.Video_360P);
    document.getElementById(`video-${user.userId}`).appendChild(element);
  }
}
```